The `filename` field on a file listed for a Claude Managed Agents session is untrusted, so TypeScript code must not use it as a local path. Build the destination from the file's `id`, giving a path like `session_files/${session.id}/${f.id}`. The name can still appear in a log message. Here `f` is an entry from the beta call `client.beta.files.list` and `buffer` holds its downloaded bytes.

```typescript
const outDir = `session_files/${session.id}`;
fs.mkdirSync(outDir, { recursive: true });
const outPath = `${outDir}/${f.id}`;
fs.writeFileSync(outPath, buffer);
console.log(`Saved ${f.filename} to ${outPath}`);
```